Anthropic's article "The path to an AI-native SDLC" advises one standard when an AI-native software development lifecycle expands to more teams. All teams use the same intent format, review policy and approval gates. Inside those limits, teams choose how they work and propose changes to the standard. The article also advises recording what was learned where the whole company can use it, by moving private laptop setups into shared skills, plugins and managed settings.